Code, a model and a person can each grade the answers that models give in an eval, and Claude Academy's Introduction to Evals course uses one word for all three: grader. When the grading falls to a second model, which looks at an answer and rules on whether it is right, that particular grader goes by the name LLM judge.